**Untrusted directories and background sessions in Claude Code**

Background sessions could once be dispatched into a directory that nobody had agreed to trust, because agent view, the research-preview screen for managing those sessions, opened with no question asked. Claude Code closed that gap in v2.1.225. Running the command below in an untrusted directory first brought up a prompt: a yes stored trust for the workspace and continued, and a no made Claude Code exit with agent view unopened. That prompt was the workspace trust dialog already used by `claude` at startup.

```bash
claude agents
```